**My backups keep overwriting each other**

*Two files named `__init__.py` land in the same backup folder and the second clobbers the first. How do I name copies in Python before a Claude text editor tool edit?*

Prefix each name with a UUID. This helper for applications that implement `str_replace_based_edit_tool` on the Claude API does that:

```python
import os
import shutil
import uuid

def backup_file(file_path, backup_dir):
    """Create a backup of a file before editing."""
    # Keep backup_dir outside the directories that Claude can edit
    backup_name = f"{uuid.uuid4()}-{os.path.basename(file_path)}"
    if os.path.exists(file_path):
        return shutil.copy(file_path, os.path.join(backup_dir, backup_name))
    return None
```

The f-string joins a fresh UUID to the file's base name, giving a unique name. `shutil.copy` places the copy in `backup_dir`, which must stay outside the directories Claude can edit. The function returns `None` when the file doesn't exist.